A Claude Code plugin installed at user scope, or installed by managed settings, is available in all of your projects, so installing it again has no purpose. Manage it from the **Installed** tab of `/plugin`, where you can enable it, disable it, configure it, or change its scope. Running `/plugin install` on such a plugin is refused with `Plugin '<name>@<marketplace>' is already installed globally`, and the last word is left out when the command had no `@<marketplace>` part.